Developers debugging an Electron app built on the Zoom Meeting SDK can match their symptom against four problem types: a join that fails after the SDK has initialized, a native addon that fails to load, callbacks that stay silent or features that behave only partially, and unstable raw data. These four headings make up the "Common Issues" page in the Meeting SDK skill of the Zoom plugin for Claude. That file is stored at `partner-built/zoom-plugin/skills/meeting-sdk/electron/troubleshooting/common-issues.md` in the GitHub repository anthropics/knowledge-work-plugins.